**Need the message ID even when typing the response fails**

*We record an ID for each Claude call. On a type mismatch, my Rust code currently logs nothing useful. Any fallback?*

Yes. When a response doesn't match its type, the Anthropic Rust SDK returns `Err(CallError::Decode(error))`, and that error still gives access to the response. Call `unvalidated()` on it to read fields one at a time:

```rust
match client.messages().create(params).await {
    Ok(message) => println!("{}", message.id),
    Err(CallError::Decode(error)) => {
        eprintln!("{error}");
        if let Some(message) = error.unvalidated::<Message>() {
            println!("{}", message.id()?);
        }
    }
    Err(error) => return Err(error.into()),
}
```

Use `if let Some(...)` around `unvalidated::<Message>()`, and read the ID with `message.id()?` in that branch. The SDK is in beta, so minor releases before 1.0 may bring breaking changes.